June 9, 2026 brought the Compliance API Activity Feed to Claude Platform on AWS, where callers could reach it at `GET /v1/compliance/activities`. Requests to that path needed IAM authorization on the platform. The IAM action that authorized reading the Activity Feed through this endpoint was `ListComplianceActivities`.